The Binder Gauntlet sample target is the IgV domain of human PD-L1, UniProt Q9NZQ7, residues 18–132. The guide to this Anthropic binder design skill tells users to work with it on their first run and to bring nothing of their own. The sample contains a small public reference panel and four public Protein Data Bank entries: the domain alone, its complex with PD-1, its complex with an engineered high-affinity PD-1, and its complex with a therapeutic antibody fragment. It is described in `sample/README.md`.